**Error codes of `bash_code_execution_tool_result_error`**

`bash_code_execution_tool_result_error` is the error form of the `content` in a `bash_code_execution_tool_result` block of the Claude API's beta Messages API. Five strings are valid for its `error_code`: `invalid_tool_input`, `unavailable`, `too_many_requests`, `execution_time_exceeded` and `output_file_too_large`. The schema calls this object `BetaBashCodeExecutionToolResultErrorParam`, and `error_code` is its only field apart from `type`.

```json
{
  "type": "bash_code_execution_tool_result_error",
  "error_code": "output_file_too_large"
}
```